"Kept by a reviewer" is the caption that a board-game rules helper on the Claude API shows in its admin page whenever Anthropic holds a message longer than usual. The developer chose those words assuming that a person always makes that decision.

The caption claims more than the record does. Such rows are `cmek_preserve` events from Access Transparency, written to the Compliance API Activity Feed when Anthropic preserves content beyond the standard retention window. Preservation ordinarily follows human review of the content. An automated safety pipeline can also initiate it, though, and the event is written either way. What it establishes is that the content's retention state changed, independent of who changed it.

A caption such as "Preserved beyond standard retention" is true in both cases. Human views have their own activity type, `anthropic_access`, which automated processing never generates.